**Schema review question: can `sent_by_user_id` be a required column, and is `content_unavailable` just another name for `truncated`?**

No on both counts, for Compliance API remote session transcripts in Claude Enterprise.

Make `sent_by_user_id` nullable. It's filled in only on agent-owned sessions, only for user messages, and only when the message can be attributed to a sender. Everywhere else it is `null`, and that includes all assistant messages.

`content_unavailable` is a separate signal at the message level. A value of `true` means that the message's content could not be returned at all, for example because it exceeds size bounds. By contrast, `"truncated": true` appears on an individual block, such as a tool block that a byte cap cut short. Store the two flags separately.